**First Python project with Claude and a local MCP server. Can someone give me the install line, the import, and what each function is for?**

On Python 3.10 or later, the `mcp` extra of the Anthropic Python SDK brings in the client-side MCP helpers, which convert Model Context Protocol (MCP) objects into Claude API types:

```bash
pip install "anthropic[mcp]"
```

```python
from anthropic.lib.tools.mcp import (
    async_mcp_tool,
    mcp_message,
    mcp_resource_to_content,
    mcp_resource_to_file,
)
```

`async_mcp_tool(tool, mcp_client)` prepares an MCP tool for `client.beta.messages.tool_runner()`, the beta runner that executes tools automatically. `mcp_message(message)` puts an MCP prompt message into Claude API message format. `mcp_resource_to_content(resource)` returns a content block, while `mcp_resource_to_file(resource)` returns a file object you can upload.